**Is "on AWS" or "on Google Cloud" enough to know what the Anthropic SDK traces?**

*A colleague told me that SDK tracing supports Managed Agents on both Google Cloud and AWS. Another says it doesn't. Who's right?*

Each is partly right, because both clouds have more than one Claude offering. For OpenTelemetry tracing in the Anthropic SDK, Claude Models on Google Cloud (Anthropic managed) lists the Messages API and Managed Agents. Claude Models on Google Cloud (Google managed) lists just the Messages API. AWS splits the same way: Claude Platform on AWS has both APIs listed, whereas Amazon Bedrock and Amazon Bedrock (bedrock-runtime) have only the Messages API. All models are covered wherever an API is listed. Find the exact name of your offering before planning Managed Agents tracing.